**Why Claude Code may exit at start when managed settings are unreadable**

If Claude Code quits at startup because it cannot read the administrator's managed settings, the behavior dates from release 2.1.247. Host-supplied settings and per-user Windows registry settings do not stand in for the unreadable administrator settings here, so the exit occurs even when they exist. The mechanism that was changed to work this way is organization sign-in enforcement.